A person who wants Claude to read a PDF or an Office file that arrived by email can have Claude fetch it from the message. The attachment is downloaded first, and Claude can then read or work with the file. Not every organization has this ability, and an organization that blocks reading email, or requires approval for it, cannot have attachments opened. The feature that makes this possible is Claude's Gmail connector.